**Claude Code won't start in an SSH remote session on one locked-down Linux box. Could memory settings on the host be the cause?**

They could. With Claude Desktop 18.57950.2 or later, two memory settings on a Linux host can keep Claude Code from starting in an SSH remote session. The first is `vm.overcommit_memory` set to `2`. The second is the `ulimit -d` limit, where some values under 7 GB cause the failure. Neither setting guarantees a failure, and not every `ulimit -d` value below 7 GB triggers one, so treat them as the things to check. These Claude Desktop versions also require a stack limit of at least 540 KB on Linux and macOS hosts.